An edtech engineer adapting Anthropic's `k12-lesson-plan-creation` skill is reading its reference file for English language arts, `references/ela.md`, in the GitHub repository anthropics/k12-teacher-skills. He cannot find the data format for target words, common student errors or the behaviors teachers watch for, and the form for observing students is not drawn out either. The ELA mapping for `lesson.json` points to two other files for these.

The entries `shared.vocabulary`, `shared.misconceptions` and `shared.look_fors` follow the schema in `references/lesson-json.md`. Look-fors are notes that name a specific student behavior, why it matters for the standard, and what to do. The observation template has no separate ELA design, since its layout matches the math layout in `references/math.md`. The engineer needs both files open to see the full format.